Anthropic's post "Preparing your security program for AI-accelerated offense" advises security teams to plan for an order-of-magnitude increase in the volume of vulnerability findings. Intake, triage and remediation tracking all need to keep pace with the growing number of vulnerabilities being exposed. Anthropic warns that a process still built around a spreadsheet and a weekly meeting is unlikely to keep up, and it suggests considering some amount of automation, with humans in the loop.